**Q: I assumed admin credentials only exist on the Claude Console side. We run Claude Enterprise, so is our program out of luck?**

No. Admin API keys and tokens are the credentials a program uses to manage either kind of Claude organization. That covers a Claude Console organization, used for building with the Claude API, and a Claude Enterprise organization, used for Claude apps such as claude.ai.

The keys differ by organization type. A Console Admin API key manages the whole Claude Console organization, and only admins create one. An Enterprise Admin API key manages a Claude Enterprise organization through the APIs that its scopes cover. Both are distinct from Developer API keys, which call Claude in one workspace or several.